Enterprise Frontier Safeguards (EFS) has general instructions that are written for Claude Platform. A platform offering EFS to its end customers on Amazon Bedrock follows them with these substitutions:

- A workspace with EFS on becomes the end customer's Bedrock project.
- A workspace without EFS becomes requests sent without a project.
- Storage is set up through AWS.
- Safety Cases, which flag possible misuse, come only as files.
- Alerts for new Safety Cases use S3 event notifications.